**Why there is no saved diff for a declined finding**

Once the patch products have been written, the entire patch working ground is deleted, so a pointer to a scratch directory or stored diff would have nothing to refer to. That is why `patches.json`, the fix record of the Claude Security plugin for Claude Code, defines no such field. For an attempt that failed review, the user gets the blocking reason and the diffstat in the declined note; the working tree and raw diff are gone because the attempt was rejected.